**Does the Claude Compliance API hand me Security posture activities already formatted for my security data store's schema, or is conversion my job?**

Conversion is your job. Anthropic documents a mapping from Security posture activities in the Compliance API to the Open Cybersecurity Schema Framework (OCSF), an open schema for security events. The mapping tells you which OCSF class and which attributes each activity corresponds to, and you implement it in your own pipeline. The step belongs in the middle of that pipeline: read the activities from the Compliance API, convert them to OCSF, and then store them. The same OCSF version, 1.6.0, applies throughout the mapping.